**Reading guide: five `type` strings in a Python Claude Managed Agents program**

Much of a Claude Managed Agents (beta) program written with the Python SDK can be understood by following the values of `type`. Each string below marks a different part of the design.

**`"agent_toolset_20260401"`** appears in the agent definition as `tools=[{"type": "agent_toolset_20260401"}]`. It grants the built-in toolset. These tools need no dispatch code, because they run automatically in the session sandbox, which handles bash, file operations and code execution. A sandbox of your own for agent-generated code is no longer required.

**`"agent"`** labels the reference that binds a session to an agent. The reference carries a version next to the ID, and the environment is a separate argument:

```python
session = client.beta.sessions.create(
    agent={"type": "agent", "id": agent.id, "version": agent.version},
    environment_id=environment.id,
)
```

**`"user.message"`** is an event travelling from client to session, and it hands over the task. In this example the stream is already open when the event is sent:

```python
with client.beta.sessions.events.stream(session.id) as stream:
    client.beta.sessions.events.send(
        session.id,
        events=[{"type": "user.message", "content": [{"type": "text", "text": task}]}],
    )
```

The nested `"text"` type describes the content block that holds the task string.

**`"agent.custom_tool_use"`** travels the other way. Its arrival is the cue for your client to run one of the custom tools that you declared. Built-in tools do not need this handling.

**`"session.status_idle"`** also comes from the session. It reports that the agent has nothing more to do, and a client compares `event.type` against it to know when to stop reading the stream.